**Q: Our Managed Agents agent has a couple of custom tools that return links. I'd like to check from Terraform whether the agent's web fetch tool is permitted to follow those. Where should I look?**

Look at `client_tool_results` in the `anthropic_beta_agent` data source of the Anthropic Terraform provider (public beta). The full path is:

```
tools.agent_toolset_20260401.configs.web_fetch.url_sources.client_tool_results
```

This read-only attribute says which custom tools' results contribute URLs that may be fetched. A null value means that it was not set, which allows every custom tool's results. Its nested schema has four read-only attributes, `all`, `except`, `none` and `only`. The parent `url_sources` can be null too, and an unset `url_sources` allows every source.